**Any way past the streaming requirement without rewriting my handler?**

*I'm hitting `streaming is required for operations that may take longer than 10 minutes` in the Anthropic Go SDK and would rather keep `client.Messages.New()` for now.*

There is one. Pass `option.WithRequestTimeout()` directly to the client or to the request. Any non-zero value prevents the error, so pick one long enough for the response:

```go
client := anthropic.NewClient(
	option.WithRequestTimeout(9*time.Minute),
)
```

Two cautions apply. A timeout on the context is no substitute, because it doesn't prevent this error. And even with a request timeout set, an idle connection can still drop, leaving you without a response. The recommended route remains streaming the response with `client.Messages.NewStreaming()`, which also avoids the error.